**The `updates` array of `ClaudeOrganizationSettingsUpdated`**

`ClaudeOrganizationSettingsUpdated` is one of the activity objects that the Claude API can return in the `data` array of `GET /v1/compliance/activities`. It carries an `updates` array, and each entry describes one organization setting that changed. The entry's `type` names the setting, `current_value` holds the value immediately after the change, and `previous_value` holds the value immediately before it. Both value fields are optional and may be null.

```json
{
  "updates": [
    {
      "type": "files_api_enabled",
      "current_value": true,
      "previous_value": false
    }
  ]
}
```